**The `info` command of `sra_geo_fetch.py`**

The `info` command of `sra_geo_fetch.py`, a script in the bio-research plugin's nextflow-development skill, fetches study information for a GEO accession. It also serves as the check for missing raw data, because some GEO datasets hold only processed data and no raw sequencing reads.

```bash
python scripts/sra_geo_fetch.py info <GEO_ID>
```

If the output shows "Runs: 0", the dataset may not have raw data in SRA, the NCBI resource where the script looks for sequencing runs.